A supervising partner has an hour to review a junior's draft that cites a dozen authorities, and he needs to know which ones deserve his time. The draft came from the `ip-legal` plugin in Anthropic's claude-for-legal repository, which tiers its citations so that verification time goes where it matters.

The tags tell him where each citation came from. One retrieved through CourtListener (U.S. court opinions, PACER dockets, citation verification) or Descrybe (primary-law search, citation treatment, quoted-language verification) is tagged with its source and can be traced back. One that came from the model's knowledge or from web search is tagged `[verify]` or `[verify-pinpoint]`, and it should be checked against a primary source before anyone relies on it. The partner starts with the citations carrying those two tags.